`--release-idle-session-min`, an option of the Claude Code self-hosted runner that releases idle sessions, was extended in version 2.1.349 on December 16, 2026. It began to also release a session that was waiting at the permission prompt of a nested subagent. Because of this, operators were told to save uncommitted changes in a `post-session` hook.